An apple orchard's packing house has an assistant for shipment paperwork. Its author works on a Windows laptop and wrote pointers such as `reference\guide.md`, alongside a rules file saved as `doc2.md`. Once deployed, the pointers produce path errors.

The assistant relies on an Agent Skill, a directory holding `SKILL.md` and supporting files. Claude navigates that directory like a filesystem, so both paths and names matter.

Paths should always use forward slashes, even when written on Windows. The pointer becomes `reference/guide.md`. Unix-style paths work across all platforms, whereas backslash paths cause errors on Unix systems.

File names should indicate content. `doc2.md` says nothing about what it holds, while `form_validation_rules.md` announces its subject before the file is opened. The author renames the file and updates the mention of it in `SKILL.md` to match.